**Q: I'm new to Claude Code and keep seeing "output styles" mentioned. What are they, and what are they made of?**

An output style is a saved set of instructions that changes Claude's role, tone, and output format. Both Claude Code and the Claude Agent SDK use them. Each style is a markdown file with two parts. First comes frontmatter, a metadata block between `---` lines with fields such as `name` and `description`. The prompt content follows it.

```markdown
---
name: Code Reviewer
description: Thorough code review assistant
---

You are an expert code reviewer.
```

Because the style is stored as a file, you write it once and can reuse it across sessions and projects.